Seconds after wiring up trace export for a library's book-recommendation kiosk, a developer checks the monitoring tool, finds it empty and starts suspecting the firewall. The Claude Console offers a more direct check. Its OpenTelemetry settings page has a **Delivery** column for each destination, the endpoint where the Claude API sends spans. First send a Messages API request or start a Managed Agents session in a workspace that the destination covers. Then look for **Healthy** in the **Delivery** column, allowing about a minute for it to appear. If the column reads **Failing** instead, hover over it to read the last error, which is the starting point for finding the cause. Traffic from a workspace outside the destination's coverage sends it no spans.